`OTEL_LOG_TOOL_DETAILS` adjusts how much tool information Claude Code puts in OpenTelemetry traces and logs. A value of `1` includes tool input arguments, MCP server names, user-authored workflow names, and raw tool error strings. A value of `0` hides third-party plugin and skill names that can appear when the variable is unset. Certain span attributes, such as `tool_name`, carry MCP server and tool names either way. Project and local settings are ignored except for off values.

```bash
export OTEL_LOG_TOOL_DETAILS="1"
claude
```